**The `model` field of a subagent**

The `model` field in a Claude Code subagent definition chooses which model that custom subagent uses. A subagent is a specialized assistant that works in its own context window. The field is optional. By default, a subagent you define runs on the same model as the conversation that starts it, so you add `model` when you want to make the choice yourself.

```yaml
---
name: repo-auditor
description: Audits a large repository and reports what it finds
model: haiku
---
```